**What stays fixed in a month-end close when more systems are connected**

The month-end-prep skill in Anthropic's Small Business plugin, kept in the knowledge-work-plugins repository on GitHub, guides Claude through closing a business's books for the month. The output is a close packet, the document that records the reconciled month. The skill can draw on many connected systems: a ledger (MYOB, NetSuite, QuickBooks, Xero or Zoho Books), Shopify settlements, Ramp card spend, Expensify expenses, and payroll from Gusto or QuickBooks Payroll.

Connecting these systems widens what gets reconciled but leaves the method alone. The reconcile sequence runs in the same order, the P&L (profit and loss) narrative is written the same way, and the close packet keeps its format. Duplicate detection and the handling of split transactions also carry over unchanged.

Connectors are not a precondition for closing. An owner who works from CSV exports and uploaded statements still gets a full close through that path, which remains available alongside the connector-based sources.

One rule holds however many sources are in play. The skill's instruction to Claude reads: "Never invent a number." When a source cannot be read, Claude names it as unavailable, and the close packet states that it was unavailable rather than filling the gap with a made-up figure.

The plugin assists with small business workflows but does not provide financial, tax, legal or HR advice. Its outputs should be reviewed by the owner and, where appropriate, by a qualified professional before use.